An on-call setup in Claude Tag attaches a Bundle that the Claude Tag API can't change. It is one of several Bundles in that category, and all of them change only in claude.ai. For domain entries, the rules that allow or block Claude's requests to hosts, this means edits to that Bundle are made in claude.ai instead of through the API. The Claude Tag API is in beta and available to Claude Enterprise organizations only.